The developer relations lead at a small startup wants to submit a notebook whose main purpose is to show off her company's tool, with a few calls to Claude included. Before investing the time, she checks whether it would be accepted.

It probably would not. The Issue & Contribution Guidelines for Claude Cookbooks (anthropics/claude-cookbooks on GitHub) say the repository generally doesn't accept four kinds of proposal:

- translations of external frameworks or projects into the SDK
- notebooks that primarily promote external tools or services
- content that duplicates existing official documentation
- proposals without concrete implementation plans

Her idea matches the second item. The same guidelines say the maintainers are looking for notebooks that showcase Claude API/SDK capabilities directly, so a proposal centered on those capabilities fits better than one centered on her product.